**Neon connector in Claude: can it make branches and set up auth, or is it SQL only?**

It does both, in addition to running SQL. Through the Neon connector listed in the Claude marketplace, Claude can create copy-on-write branches, which the listing describes as being for isolated work. The connector can also provision Auth and the Data API. You request these things with natural language commands, as with everything else the connector does. Related names in its tool list are `create_branch` and `configure_neon_auth`. The listing says to review and authorize actions like these before execution.